Four kinds of organization have no alternative to moving Claude API calls that use another organization's credentials out of their Claude Managed Agents (beta) sandboxes: those belonging to a K-12 school or district, those on Claude Models on Google Cloud (Anthropic managed), those on Claude Platform on AWS, and those with HIPAA readiness enabled. One match for the organization that runs the session is enough. These organizations cannot use the list of trusted organizations.